Deploying code doesn't by itself make Claude offer **Continue with Claude** to the people who add a connector from its listing. Two things come first: the developer requests that the dialog box be enabled, and Anthropic reviews the connector. This opt-in capability is called sign-up from your connector. Because it is part of the Signing in with Claude Beta Service, expect possible changes to endpoints, parameters and behavior while the beta lasts, and keep in mind that this prerelease software might not suit production.